Fifteen sub-sectors have ready-made lists of starter companies. Five belong to Technology / Software: Vertical SaaS, Fintech, Cloud Infrastructure / DevTools, Cybersecurity and AI / Machine Learning. Three fall under Industrials / Logistics (Space / Aerospace, Robotics / Automation, Logistics / Supply Chain) and three under Healthcare / Life Sciences (Medical Devices, Digital Health, Biotech / Pharma). Consumer has two, Consumer Social / Media and E-Commerce / Marketplace, as does Energy / Climate, with Clean Energy and Climate Tech. This five-sector layout is how the Sector Seed Companies Reference of the S&P Global plugin's funding-digest skill is organized.